`GET /v1/organizations/spend_limits/effective` reports on the entire current membership of a Claude Enterprise organization. For each person, this Spend Limits API endpoint supplies three things: the resolved limit, the `source` level that the limit came from, and the period-to-date spend. Being a `GET` endpoint, it requires an Enterprise Admin API key that carries the `read:spend_limits` scope. The same scope also covers the other spend limit read, `GET /v1/organizations/spend_limits/{spend_limit_id}`.